# Deployment Note: Environment for Two Python Jobs on Anthropic SDK v1.0

A platform team ships one container image for two scheduled jobs. The first calls Claude through the Python SDK's `AnthropicBedrock` client. The second lists workspaces and API keys through the Admin API, which manages an organization's resources. This note records what the environment must provide.

| Setting | Requirement | Reason |
|---|---|---|
| Interpreter | Python 3.10 or later | Minimum set by SDK v1.0 on August 20, 2026 |
| HTTP library | `httpx2` | v1.0 moved to this maintained, API-compatible fork of `httpx` |
| AWS region | Configured explicitly | v1.0 made `AnthropicBedrock` raise an error when none is set; it no longer assumes `us-east-1` |
| Admin credential | `ANTHROPIC_API_KEY` holding an Admin API key, or `ANTHROPIC_AUTH_TOKEN` holding an `org:admin` OAuth token | The two sources that the SDKs and `ant` CLI read |

The second job uses `client.beta.organization`. That namespace arrived on August 26, 2026, in the Python, TypeScript, C#, Go, Java, PHP, and Ruby SDKs, alongside Admin API support in the `ant` CLI. Workspaces and API keys were both in scope, as were organization info, members, invites, workspace members, rate limits, service accounts, workload identity federation issuers and rules, and customer-managed encryption keys.

A proposed third job would pull usage and cost reports. That release left those reports curl-only, together with the Claude Enterprise user-management and analytics endpoints, so the job cannot be planned around the namespace as released.

If a job ever invites members, note a later change: from January 7, 2027, API keys by default could no longer perform sensitive actions such as that in a Claude Console organization, and an access token was the replacement.